**Q: Hi all! My script calls the Compliance API to delete Claude project documents, and I'd love a simple check that the delete really went through. Is there something in the response I can compare against?**

Yes, look at the `type` field. In the response from the Delete project document endpoint (`DELETE /v1/compliance/apps/projects/documents/{document_id}`), `type` is the constant string `"claude_project_document_deleted"`, and its purpose is to confirm the deletion. Because it is a constant, your script can compare against that exact text. A successful 200 response looks like this:

```json
{
  "id": "id",
  "claude_project_document_id": "claude_project_document_id",
  "type": "claude_project_document_deleted"
}
```

Once you see that value, the project document has been hard-deleted permanently.